The managing director of a consultancy is deciding whether to give an AI assistant to a handful of heavy users or to every team. He wants to know whether wider use adds anything beyond more individuals working faster. Airtree Partner Jackie Vullinghs gave one firm's answer in a Q&A with Anthropic: using Claude Cowork across teams multiplied its value. The reason was reuse. Skills, which Airtree staff create to automate routine tasks, could be built by one person and then used by everyone. As a result, Vullinghs said, "Cowork became shared firm infrastructure rather than just an individual productivity tool." Airtree's Skills include one for board meeting preparation, one for board summaries and one for company research.